# Reference card: following the latest channel of Claude Code

The `latest` release channel serves every Claude Code release as soon as it ships, whereas `stable` typically trails by about a week. What it takes to be on `latest` differs between the native installer and the Linux package repositories.

**Native installer.** No extra argument is needed, because the latest version is the default. Run `curl -fsSL https://claude.ai/install.sh | bash` on macOS, Linux, or WSL. In Windows PowerShell the command is `irm https://claude.ai/install.ps1 | iex`, and Windows CMD uses `curl -fsSL https://claude.ai/install.cmd -o install.cmd && install.cmd && del install.cmd`.

**apt (Debian, Ubuntu).** The channel is named twice in the `deb` line, once in the URL path and once as the suite. The stable line contains `apt/stable stable main`, and both words must change. With the signing key already downloaded and verified, run:

```bash
echo "deb [signed-by=/etc/apt/keyrings/claude-code.asc] https://downloads.claude.ai/claude-code/apt/latest latest main" \
| sudo tee /etc/apt/sources.list.d/claude-code.list
sudo apt update
sudo apt install claude-code
```

**dnf (Fedora, RHEL).** One line in the `[claude-code]` section of `/etc/yum.repos.d/claude-code.repo` selects the channel. Point `baseurl` at the latest repository in place of `rpm/stable`:

```ini
baseurl=https://downloads.claude.ai/claude-code/rpm/latest
```

**apk (Alpine Linux).** Repositories are listed one per line in `/etc/apk/repositories`. On a machine set up for `stable`, delete the stable entry with `sed` and append the latest entry:

```sh
sed -i '\|downloads.claude.ai/claude-code/apk/stable|d' /etc/apk/repositories
echo "https://downloads.claude.ai/claude-code/apk/latest" >> /etc/apk/repositories
```